**Load balancer restarts sometimes cut our Claude API streams halfway through. What error should each SDK client expect to see?**

When the connection drops after the stream has started, expect the following:

| SDK | What you get |
| --- | --- |
| Java | `AnthropicIoException` |
| Ruby | `APIConnectionError` |
| Rust | `StreamError::Connection(error)` |
| Go | A non-`nil` `err` that isn't a `*anthropic.Error` |
| PHP | No SDK class |

PHP needs extra care. The SDK defines no exception for a mid-stream drop, so you see either the HTTP client's own exception or nothing at all. With Guzzle 7, a connection reset raises `\RuntimeException`. If the server closes the connection, the stream ends with no error, so check that a `message_stop` event arrived. In Rust, use the `StreamError` variant, since `CallError::Connection(error)` is for a call that fails before streaming starts.